# How to Submit a Zoom Scribe Batch Job

These steps follow the submit example in the scribe skill of the partner-built Zoom plugin for Claude, found in the anthropics/knowledge-work-plugins repository.

1. **Address the request.** Send a POST to `https://api.zoom.us/v2/aiservices/scribe/jobs` with the headers `Authorization: Bearer $TOKEN` and `Content-Type: application/json`.
2. **Lay out the body.** It is JSON with four objects: `input`, `output`, `config` and `notifications`.
3. **Point to the audio.** In `input`, the example sets `mode` to `PREFIX`, `source` to `S3` and `uri` to an S3 prefix of audio. The bucket name shown is a placeholder.
4. **Choose where transcripts go.** In `output`, it sets `destination` to `S3`, `uri` to a transcripts prefix and `layout` to `PREFIX`.
5. **Supply AWS credentials twice.** Each of `input` and `output` has its own `auth.aws` block with `access_key_id`, `secret_access_key` and `session_token`.
6. **Set the options.** The example's `config` uses the language `en-US` and sets both `word_time_offsets` and `channel_separation` to `true`.

The full request body looks like this:

```json
{
  "input": {
    "mode": "PREFIX",
    "source": "S3",
    "uri": "s3://example-bucket/audio/",
    "auth": {
      "aws": {
        "access_key_id": "...",
        "secret_access_key": "...",
        "session_token": "..."
      }
    }
  },
  "output": {
    "destination": "S3",
    "uri": "s3://example-bucket/transcripts/",
    "layout": "PREFIX",
    "auth": {
      "aws": {
        "access_key_id": "...",
        "secret_access_key": "...",
        "session_token": "..."
      }
    }
  },
  "config": {
    "language": "en-US",
    "word_time_offsets": true,
    "channel_separation": true
  },
  "notifications": {
    "webhook_url": "https://example.com/webhooks/scribe",
    "secret": "replace-me"
  }
}
```